A finance team that has a variance workbook and needs slides for the board can have Claude Cowork produce them. The output is a .pptx file with three executive pages: headline (result vs plan), drivers (the top movers) and outlook (what carries into the next quarter). Claude Academy files this workflow under Finance, gives it a 10-minute duration and calls it "Variance to exec slides."